A deployment of the shopping agent in Anthropic's anthropics/commerce-agents repository may register a presentation tool built for the shape of a particular plan, and Claude is then told to use it. The display rules do not change: a short label for every step, a single line of detail, the step's items (omitted on the outline-only framing turn), and Claude's pick listed first when options exist. Without such a tool, the `planning-goals` skill has the plan shown through `present_plan`.